**After our second cluster's MCP tunnel setup (Claude Enterprise) died with `maximum of 2 non-archived certificates`, I deleted that install. What's the way back?**

It takes three steps. First, work with an Owner in claude.ai to revoke a certificate that no install uses, which makes room for the new certificate authority (CA). Confirm that it really is unused, since requests fail at once on any install whose CA is revoked, until an Owner adds it again or you replace it.

Second, continue the setup. You removed the failed install, so add the cluster again (for a host, you would add the host again). Had you left the install in place, you would run setup again.

Third, test the tunnel with a tool call to confirm the fix.